**If my callbacks on async Claude calls are slow, say each does a SQL lookup, the Java SDK just queues the extra work until a thread frees up, doesn't it?**

No. The Anthropic Java SDK's completion executor, which starts async requests, processes responses and runs callbacks chained with methods like `thenApply`, has at most 64 threads by default. Once blocking callbacks occupy all 64, further work runs on whichever thread submits it. That can stall the thread that made the call, or one of the HTTP client's own threads.

For callbacks that block, give the client your own executor through the `completionExecutor` builder method. That method is available in the latest version of the Java SDK, so upgrade if your builder lacks it. Dedicate the executor to that one client, because closing the client shuts down an `ExecutorService` passed this way.